**The card we use for Claude Team is in my personal name, but accounting wants the company name on the invoices. Possible?**

Yes. Claude Team plan invoices can carry a name other than the one tied to your payment method. An organization Owner opens Organization settings > Billing and, while adding or updating the payment method, checks the box labeled "Use a different name on invoices". The option appears in that add-or-update step, so if your card is already on file, the Owner can update the payment method and check the box there.